**Decision guide: which claim does a siege proof.md present as its theorem?**

The `/math-proof:siege` skill of the math-proof Claude Code plugin keeps a ledger of claims marked PROVED, REFUTED or OPEN. One claim is the goal, recorded in a [GOAL] line, and the judge sub-agent may raise the goal to a more significant statement once it is proved. A run can therefore end with a proved goal behind it and an unproved one ahead. The FINALIZE BRIEF settles which is the main claim.

**Question 1: did the newest goal fall short?** It did if the newest [GOAL] line is not PROVED. It also did if the line is PROVED but lacks certification by two [AUDIT] lines and its written proof does not survive the verify report and the judge's repairs.

**Question 2: is there a fallback?** Look for a PROVED [GOAL] line, in force in the ledger, for a different claim. With several, take the most recent.

**If both answers are yes:**
- The proved goal is stated and proved as the document's theorem, and is not presented as a lesser result.
- The raised goal comes after it, reported as attempted and not as a gap in the main claim.
- The Status section names the main claim and says the raised goal was not reached.

The earlier SELECT BRIEF, which picks routes for a last wave of full proof attempts, matches this. When a goal was proved and a later, raised goal was not, the draft's main claim is the proved one, yet concrete routes toward the raised goal may still be committed.

The judge's final reply, under 200 words, reports on the main claim so defined. Its first line begins exactly "MAIN CLAIM: PROVED" or "MAIN CLAIM: NOT PROVED", then a dash and that claim in one clause. The Status paragraph follows. A complete disproof counts as PROVED, as does a complete proof.